# Review: a draft plan for connecting Linear to Claude Tag

An admin circulated this plan before setting up the Claude Tag Linear connector:

```text
1. Treat the connector as a Linear MCP server.
2. Create an unscoped API key in Linear; restrict projects later in Claude Tag.
3. Paste the key into the connect form.
4. Work out which URL to put under Allowed websites.
5. Skip the Linear plugin.
```

**Step 1 has the type wrong.** The connector calls Linear's HTTP API. It is neither an MCP server nor a member's personal claude.ai connector, and the plan should describe it as an API connection.

**Step 2 cannot work as written.** The projects Claude can write to can be limited only in Linear. Scope the key to specific Linear teams while creating it, and drop the idea of restricting projects afterward in Claude Tag.

**Step 3 is fine and can be more exact.** The field is named **Claude's API key**, and it takes a Linear personal API key. A quick check before pasting is that the value starts with `lin_api_`.

**Step 4 is unnecessary.** The form's other field, **Allowed websites**, comes preset to `api.linear.app`.

**Step 5 should be reversed.** Claude relies on the Linear plugin from Anthropic's plugin marketplace to know how to call the API, so the connector and the plugin should be set up as a pair.